Operational costs fell 60% and response latency improved 20% on the API side of Smartsheet's Claude deployment, according to the work management company. Follow-up queries saw cache hit rates of 90%, against 70% across the integration as a whole. Smartsheet attributed the cost and latency gains to a single technique used across its Claude API integration: prompt caching.